Credential precedence, in the Anthropic SDK, is a fixed five-tier lookup for the credential used to call the Claude API. The SDK works down this list and stops at the first source that yields one:

1. Constructor arguments passed to the client
2. `ANTHROPIC_API_KEY` or `ANTHROPIC_AUTH_TOKEN`
3. A profile named explicitly in `ANTHROPIC_PROFILE`
4. The Workload Identity Federation environment variables
5. The implicit active profile

Workload Identity Federation exchanges an identity provider's JWT for a short-lived Anthropic token. Its variables win only when tiers one through three yield nothing.